A card that should feel "soft and elevated", with a 12px border-radius, 24px horizontal padding, a medium box-shadow of 0 4px 12px rgba(0,0,0,0.1), and a hover state that lifts it with translateY(-1px) and slightly deepens the shadow: that is the content of a sample prompt for a design playground's output panel. It illustrates an instruction to Claude to phrase the output as a direction to a developer rather than as a spec sheet. The instruction and sample appear in the design-playground template of the playground skill, in the Playground plugin of anthropics/claude-plugins-official.